**Largest file size (MB)** is the fallback fix when big uploads threaten the Inference hooks circuit breaker (Claude Enterprise; file checks are in beta). With **Send file content** on, an AI security server that refuses large request bodies returns HTTP `413`, and that status is a failure. Repeated large uploads can therefore trip the breaker, after which prompts and files fail or go uninspected according to **Failure handling**. The preferred remedy is making the server accept the full request size. Where that can't be done, lower this setting so file frames stay under what the server accepts.